Under `client.beta.sessions.threads`, the Python SDK wraps the thread endpoints of Claude Managed Agents (beta). A thread is one agent's isolated event stream inside a multiagent session. The five methods are:

```python
threads = client.beta.sessions.threads

threads.list(session_id)
threads.retrieve(thread_id, session_id=session_id)
threads.archive(thread_id, session_id=session_id)
threads.events.list(thread_id, session_id=session_id)
threads.events.stream(thread_id, session_id=session_id)
```

Listing needs the session ID alone. Each of the other four takes the thread ID first and the session ID as the `session_id=` keyword. The SDK sets the `managed-agents-2026-04-01` beta header on these calls automatically.